For someone who has a room brief and wants it turned into a finished furniture plan viewed from above, complete with a style palette, the Claude marketplace lists a plugin built for that job. The output is stored in the person's own MegaScenes library. That plugin is Interior Design AI, which describes itself as a room plan studio.